`updateViaUpdatesHost`, the Claude Desktop managed-configuration key that moves the update feed to `releases.claude.com`, is overridden in one case. When a mobile device management (MDM) profile sets `bootstrapUrl` to a `config.claude.com` URL and leaves `bootstrapEnabled` on, the app reads the feed from `releases.claude.com` regardless of this key's value. Administrators should still turn the key on in that setup, because an older version of Claude Desktop reads the feed from that host only when `updateViaUpdatesHost` is on.